**Code Review in a Claude Code security stack**

Code Review is the Claude Code feature that runs on pull requests, and it is available on Team and Enterprise plans. It is a multi-agent review of both correctness and security, carried out with full codebase context. In a layered security setup it fills the pull-request stage: the in-session security-guidance plugin reduces the issues that reach a pull request, and Code Review catches those that do.